**Test setup** confirms only one thing about the KMS key of an Enterprise Frontier Safeguards (beta) storage bucket: that Anthropic can use it through Amazon S3. This check in the Claude Console's **Connect storage** dialog doesn't examine the key's policy or settings such as rotation. If you create the key with your own tooling, compare those with the CloudFormation template yourself. The key must be single-region and symmetric, have rotation on, sit in the bucket's AWS account and region, and carry the template's key policy.